**Glossary for teams operating Claude Managed Agents from Java**

These terms apply to Claude Managed Agents as used through the `ant` CLI and the beta namespace (`client.beta()`) of the Anthropic Java SDK.

**Agent.** The object that carries the model, the system prompt and the tools. Sessions refer to it.

**`agent_with_overrides`.** A form of a session's `agent` field. It lets one session replace the agent's model, system prompt or tools, and the replacement lasts for that session only.

**`ant apply`.** The Anthropic CLI command that syncs agent and environment definitions kept as files under version control. Defining these resources in files and applying them is recommended over creating them inside application code.

**Control plane.** The work of creating and updating agents and environments. In the recommended arrangement, the `ant` CLI owns it.

**Data plane.** The work of running sessions with an agent ID that was stored earlier. Application code, such as a Java service calling `client.beta().sessions().create`, owns it.

**Environment ID.** The identifier of a Managed Agents environment, recognizable by the prefix `env_`. When Java code creates an environment with `client.beta().environments().create(...)`, the returned object reports the value:

```java
System.out.println("Environment ID: " + environment.id()); // env_...
```

**Programmatic provisioning.** Creating agents or environments through SDK calls. It is available for cases where code has to do the provisioning, as the alternative to files synced with `ant apply`.